**One event for refusals, proxy denials, and hook blocks**

In Claude Code v2.1.307 through v2.1.311, a hook blocking a result or the end of a turn could produce a dedicated OpenTelemetry record. So could the sandbox's network proxy refusing a connection or request, or a check refusing a tool call or requiring a permission prompt, although some calls produced none. No setting of its own controlled the record, because it went out alongside the other events. Its name was `claude_code.safety_event`, and versions from v2.1.312 on no longer emit it.